**I requested `claude-opus-5-5`, but the response's `model` says something else. How do I see token counts per model?**

When a server-side fallback model answers (Claude Messages API, beta `server-side-fallback-2026-07-01`), the top-level `model` field carries that fallback model's ID. The per-attempt breakdown is in `usage.iterations`: the requested model's attempt has type `message`, and the fallback attempt has type `fallback_message`. Below, `FALLBACK_MODEL_ID` stands for the fallback model's ID.

```json
"iterations": [
  {
    "type": "message",
    "model": "claude-opus-5-5",
    "input_tokens": 535,
    "output_tokens": 0,
    "cache_read_input_tokens": 0,
    "cache_creation_input_tokens": 0
  },
  {
    "type": "fallback_message",
    "model": "FALLBACK_MODEL_ID",
    "input_tokens": 412,
    "output_tokens": 264,
    "cache_read_input_tokens": 0,
    "cache_creation_input_tokens": 0
  }
]
```

Every entry reports its own model and four token counts. Each attempt is billed at its own model's prices.